**`accessed_at` and `created_at` precision rules**

`accessed_at` has zero, three, six, or nine fractional digits in a leaf (log entry) of the beta Access Transparency transparency log, whichever is the shortest form that preserves its nanoseconds exactly. `created_at` follows a different rule: no fractional digits when its microseconds are zero, and exactly six otherwise. Both are RFC 3339 UTC with a `Z` suffix. These rules matter when a timestamp is re-derived from another representation. Otherwise every string, `reason_code` and both timestamps included, is copied byte for byte as the Claude Compliance API's Activity Feed serves it.